Output token counts can rise after a Messages API workload moves from Claude Opus 4.8 to Claude Fable 5.2, even when only the model ID changed. Requests that omitted the `thinking` field ran without thinking on Claude Opus 4.8, but on Claude Fable 5.2 they think. That reasoning is charged as output tokens and shares the `max_tokens` limit with the visible answer. Two settings deserve review: `max_tokens`, and `effort`, which controls how deeply the model thinks and can be lowered to reduce thinking. The default behind the change is called adaptive thinking.